**Q: How do I review what Claude Tag has remembered and done over time?**

Look in three places:

- **Memory:** an Owner can open, edit, or delete the memory files of each Slack workspace and each channel. Deleting a memory file doesn't delete session transcripts.
- **Scheduled work:** the Activity page lists it.
- **Actions in connected tools:** these land in each tool's own logs, under Claude Tag's service accounts.

One exception affects how you read those logs. Work done with a member's personal connectors is recorded under that member's name instead of a service account, so searching only for Claude Tag's service accounts will miss it.